Organizers of a film festival want to feed schedule changes to Claude during running conversations. Their volunteer chat calls the Messages API on the Claude API, and a planned logistics agent would use Managed Agents through Claude Models on Google Cloud (Anthropic managed). The developer wonders whether one model can serve both.

It can. Mid-conversation system messages are available on both platforms, through both the Messages API and Managed Agents, with the same 13 models:

- Claude Fable 5.2, 5.1 and 5
- Claude Mythos 5.2, 5.1 and 5
- Claude Opus 5.6, 5.5, 5 and 4.8
- Claude Sonnet 5.6 and 5.5
- Claude Haiku 5.5

The chat appends a message with `role` `"system"` to `messages` where the change starts to apply. The agent receives a `system.message` event, which applies to that turn and all later turns.